**My lead wants a number for what tool result clearing buys us on Claude Opus 5.6. Anyone have a Python snippet?**

Call `client.beta.messages.count_tokens` in the Python SDK with your clearing configuration, then subtract the edited count from the original count. Context editing is in beta, so the `betas` value is needed.

```python
client = anthropic.Anthropic()

response = client.beta.messages.count_tokens(
    model="claude-opus-5-6",
    messages=[{"role": "user", "content": "Continue our conversation..."}],
    betas=["context-management-2025-06-27"],
    context_management={
        "edits": [
            {
                "type": "clear_tool_uses_20250919",
                "trigger": {"type": "input_tokens", "value": 30000},
                "keep": {"type": "tool_uses", "value": 5},
            }
        ]
    },
)

saved = response.context_management.original_input_tokens - response.input_tokens
print(f"Savings: {saved} tokens")
```

Swap the placeholder message for your own conversation history. This configuration starts clearing old tool results once the prompt passes 30,000 input tokens and preserves the 5 latest tool use/result pairs. `original_input_tokens` is the count before clearing, and `input_tokens` is the count after it.